Aisha buys for a shop that sells several tea brands. Before calling one of her suppliers she has two questions: how quickly are its products selling, and how long will the stock on the shelves last at that pace?

The shop's stock is tracked in Katana Cloud Inventory, inventory management software for product businesses. Its Claude marketplace listing describes a purchasing feature in these words: "get sales speed and days of cover for a brand or supplier, then the purchase order ready to create." Sales speed answers her first question. Days of cover, the number of days that current stock would last, answers her second. She can ask by brand or by supplier. The listing describes the purchase order that follows as ready to create, so the analysis leads directly into the order itself.